`imagePullSecrets` is the Helm value where you list the pull Secret for MCP tunnel images that you built and pushed to your own registry for Claude Enterprise. Create the Secret before you deploy, and check for your digests when you render the chart. The Docker Compose counterpart is signing in to the registry on each host. If you haven't written this install's own files yet, only record each built image's repository and digest for now.